**Should I build the sandbox first when setting up a managed agent?**

*My instinct is infrastructure first, so I was going to configure the environment before deciding much about the agent. Does Claude Managed Agents onboarding work that way?*

It puts the environment third. Setup for Claude Managed Agents moves through four steps:

1. **Describe** the task: what the agent should do and what kicks it off (a person, an event or a schedule).
2. Configure the **agent**, drafting its tools, skills, model and system prompt from that description.
3. Configure the **environment**, the sandbox the agent runs in.
4. Start a **session**, which is a run of the agent.

The Console quickstart follows this same arc of describe, agent, environment, session.